**A guard clause on `work.data.type`**

*My habit with queues is to switch on the message type before dispatching. For the Claude Managed Agents self-hosted work queue, which `work.data.type` check belongs ahead of `handle_item`?*

None is required. `handle_item`, the SDK method that services one already-claimed work item, skips non-session items by itself and force-stops them. Your drain loop can therefore forward everything the poller yields:

```python
async for work in client.beta.environments.work.poller(
    environment_id=environment_id,
    environment_key=environment_key,
    block_ms=None,
    reclaim_older_than_ms=2000,
    drain=True,
    auto_stop=False,
):
    await client.beta.environments.work.worker(workdir="/workspace").handle_item(
        work_id=work.id,
        environment_id=environment_id,
        session_id=work.data.id,
        environment_key=environment_key,
        work_secret=work.secret,
    )
```

The type check you do still need in this Python pattern is on the webhook: start the drain only when `event.data.type` is `"session.status_run_started"`.